# Advice column: "My clock is tiny, so why is my Claude cache useless?"

**The letter.** *I turned on prompt caching for my scheduling assistant, which runs on Claude Opus 5.5. The first line of my system prompt states the current time. It is a handful of tokens, yet every request seems to be billed as a cache write. What went wrong?*

**The reply.** Location matters here, and length does not. Claude's prompt cache looks for a byte-exact match on the start of the request, reading tools, then the system prompt, then messages. From the first differing byte onward, nothing can be reused. Your clock sits ahead of the stable instructions and the whole message history, so all of that is written afresh each time. A queue position in that spot would do the same damage.

Anthropic tested a close relative of your case. A 25-token status line opening the system prompt forced each request to write the full conversation. Once the line moved to the end of the newest user turn, the cache read survived. Move your clock there, after the last cache breakpoint, and leave old times in earlier turns untouched.

The fix is worth making. Writing to the 5-minute cache costs 1.25x the input price, while Claude Opus 5.5 reads at 0.05x. At list prices you pay 25 times the read price for every rewritten token, and Claude Sonnet 5.5 has the same ratio. On Claude Haiku 5.5, where a read is 0.1x, the ratio is 12.5.

If you have other integrations that lack caching altogether, Claude Code can add it. Its bundled Claude API skill needs one prompt:

```text
/claude-api add prompt caching to this integration
```